The office manager at a small veterinary clinic needs a handbook for new receptionists. Three colleagues have to contribute to it, and the procedures it describes change every few months.

Claude Docs fits both needs. Anthropic's announcement of September 16, 2026 says that Claude Docs lets a user write a document with Claude and their team and keep it up to date as it changes. To begin, the manager asks Claude for a document in any conversation or from the Artifacts tab. Edits can then be made with Claude or directly. The Docs template is in beta on paid plans, so a clinic on the Team plan has it on by default, while an organization on Enterprise needs an Owner to turn it on first.